# Exercises: predict the outcome of a Linked billing refresh

Each exercise concerns a customer's OAuth refresh token sent to `auth.claude.com` under Linked billing, part of the Claude Platform OAuth beta. Recall that a successful refresh replaces the token that was sent.

**1.** An hour-old token is replaced, the network drops before the answer arrives, and the app's resend lands 3 seconds later.

*Answer:* This is the first repeat within 30 seconds. It returns a new pair of tokens, and the pair from the lost answer is revoked.

**2.** The same old token arrives a third time, 12 seconds after it was replaced.

*Answer:* It gets `invalid_grant`. The connection survives, because the token still arrived within 30 seconds.

**3.** A token issued 20 seconds earlier is replaced, and its first resend arrives 5 seconds afterward.

*Answer:* The token was under 30 seconds old at replacement, so even this first repeat gets `invalid_grant`. The connection stays.

**4.** The client reports a connect timeout.

*Answer:* The request never reached `auth.claude.com`, so the token wasn't sent. Try it again later.

**5.** The client connects, sends the request and hits a read timeout.

*Answer:* The refresh might still be running. Don't send the token again. Stop refreshing this customer and link them again.

**6.** After exercise 5, 200 other customers are due for a refresh.

*Answer:* A timeout, like a `5xx` or a lost connection, can signal a fault at `auth.claude.com`. Since it forced you to stop refreshing one customer, pause the others and refresh a single customer as a test.

**7.** The test refresh gets `invalid_grant`. A test with another customer then gets a `500`.

*Answer:* Moving to another customer was correct after `invalid_grant`. The `500` is not a pass, so the remaining refreshes stay paused. They resume only when a test refresh returns new tokens.